A non-lawyer who plans to submit a comment to a regulator, and who has not yet reviewed it with an attorney, is given a brief to take to that conversation. It identifies the regulator, docket and deadline of the rulemaking or inquiry and summarizes what the proposed comment says and which sections it addresses. Unresolved questions, possible problems and questions for the attorney make up the rest. Anthropic's regulatory-legal plugin (claude-for-legal repository) provides this brief through its `comments` skill.